Hannah teaches history and edits her worksheets in Word in a web browser. Her wrist is sore, and she wants to give Claude instructions by voice for the rest of the week. Claude for M365 includes dictation, which lets people speak prompts instead of typing them, but Hannah can't use it where she works. The feature needs a desktop Office application, since browser-hosted add-ins have no access to the microphone. She still has two ways to avoid the keyboard in Office on the web. One is the dictation built into her computer's operating system. The other is the dictation feature that her Office application provides. The same two substitutes apply to anyone using Claude for Excel, PowerPoint, or Outlook on the web rather than on the desktop.